**A file opens for you but Claude refuses it**

You may be able to open a document or email in Microsoft 365 while Claude declines to read it, or notice that some emails are missing when Claude lists a mail folder. On Enterprise plans, one cause is an organization-level block. The Microsoft 365 connector turns away content that has a blocked label, along with content where it can't work out the label at all. The labels in question are Microsoft Purview sensitivity labels.